Once a prompt exceeds 100,000 tokens, Claude Haiku 5.5 charges $0.50 USD for each million input tokens and $2.50 USD for each million output tokens. Anthropic calls these the model's long-prompt prices. A prompt of 100,000 tokens or fewer is billed at $0.10 USD per million for input and $0.50 USD per million for output. For example, a sublease agreement that takes 108,000 input tokens to summarize falls under the long-prompt prices.